Dynamic filtering places a code step between retrieval and context in the Claude Platform web fetch tool. Claude writes and runs code over the fetched content, keeps the relevant information and discards the rest, which cuts token consumption while maintaining response quality. It is available with Claude 4.6 and later models and with Claude Mythos Preview, in `web_fetch_20260209` and later tool versions. Those versions are not eligible for Legacy ZDR or EFS ZDR (Zero Data Retention) by default, precisely because they use this feature.